**`WithLoadDefaultConfig` (Go) and `BedrockBackend.fromEnv()` (Java)**

`bedrock.WithLoadDefaultConfig` in Anthropic's Go SDK and `BedrockBackend.fromEnv()` in its Java SDK connect the client to Claude on Amazon Bedrock using the default AWS credential provider chain. The Go option lives in `github.com/anthropics/anthropic-sdk-go/bedrock`:

```go
client := anthropic.NewClient(
	bedrock.WithLoadDefaultConfig(context.Background()),
)
```

The Java class is `com.anthropic.bedrock.backends.BedrockBackend`:

```java
AnthropicClient client = AnthropicOkHttpClient.builder()
    .backend(BedrockBackend.fromEnv())
    .build();
```

For Claude models numbered 4.6 or lower, pin the SDK to a version before API version `2026-10-21` became the default, since requests with that version can return a 400 error on Bedrock.